Volume, language, and consistency were the three pressure points in one humanitarian feedback process before Claude was introduced. More feedback came in than teams could get through quickly; local dialects were hard to translate and reply to; and the same case might receive different severity grades from two different people. Behind these problems was a manual chain of transcription, translation, reading, theming, severity grading, and routing for every report. The process belonged to CARM, the Community Accountability Reporting Mechanism of Prosper Global.